**Troubleshooting entry: Claude Code returns `API Error: 401` on a network home directory**

*Symptom.* A request in Claude Code fails with `API Error: 401`, and the Claude Code configuration directory lives on a network filesystem. The configuration directory is `~/.claude`, unless you pointed the `CLAUDE_CONFIG_DIR` environment variable somewhere else.

*What to check.* Find out whether that filesystem is full, or whether you have used up your own quota on it. Either condition matters. When there is no room left, Claude Code cannot write a new login, or a renewed one, to the plaintext `.credentials.json` file.

*Fix.* Do these two steps in order, because the new login needs space to be saved.

1. Delete files you no longer need from the filesystem that holds `~/.claude`. If you set `CLAUDE_CONFIG_DIR`, free space on the filesystem that holds that directory instead.
2. Sign in again. At the Claude Code prompt, run `/login`. From your shell, the command is:

```bash
claude auth login
```

*Older versions.* Before v2.1.318, a full network filesystem could do more damage than blocking the write. When Claude Code saved the login file there, it could overwrite a stored login that was still valid with an empty file. Commands run afterward then reported `Not logged in`.

*If something is still wrong.* Check that `claude --version` works. If it does, run the built-in diagnostic command, which produces an automated report:

```bash
claude --version
claude doctor
```